"Agent architecture in practice" is a topic of the on-demand webinar "How Anthropic and Asana transform work at scale with AI agents." It covers what the webinar describes as design patterns that work for AI agents, and it names orchestrator-worker models as an example. The topic also takes up when to use each approach, so it deals with choosing among the patterns as well as with the patterns themselves.